After a refactor, a meal-delivery company's Express server applies `.json()` parsing to every route. From that day, genuine notifications from Claude Managed Agents are rejected as unverified, even though the logged JSON looks the same as before.

Looking the same is not enough. Managed Agents webhook deliveries are HMAC-signed, and the SDK's `beta.webhooks.unwrap` verification must receive the raw request body. Frameworks that re-serialize JSON change the bytes, which breaks the MAC (the message authentication code being checked). Express `.json()` does this, and so does Flask's `.get_json()`.

The webhook route has to hand over the body exactly as it arrived, with the headers untouched. The Python and Flask form shows the pattern, using `get_data` in place of `get_json`:

```python
event = client.beta.webhooks.unwrap(
    request.get_data(as_text=True),
    headers=dict(request.headers),
)
```

Separate parsing is unnecessary, because `unwrap()` returns the parsed event.